**A developer asks:** The Anthropic federation issuer has a mode called `inline`. What is that for in a SPIFFE setup?

**Answer:** It lets you federate a SPIFFE trust domain with the Claude API without hosting a public OIDC discovery endpoint. In `discovery` mode, Anthropic reads a discovery document from a public HTTPS URL. With `inline`, you export the trust domain's JSON Web Key Set (JWKS) and register it directly with the federation issuer. The token requirements of Workload Identity Federation still apply: workloads present JWT-SVIDs (signed JWTs, not X.509-SVIDs) requested for the audience `https://api.anthropic.com`, with `iat` present and `iss` set to the `issuer_url` you registered.